A freelance copywriter starts a long contract with a marketing agency and wants to work in the agency's shared Claude account. She considers writing to Anthropic to ask to be let in.

Her request belongs with the agency. The agency has a Claude for Work account (the Team or Enterprise plan), and under Anthropic's Commercial Terms of Service it is the "Controller" of the data that its Users submit. Two things come with that role. First, the customer has control over who can be a member of its team, so the agency decides whether the copywriter joins. Second, the customer provides Anthropic with instructions for how submitted data can be used, so once she is a member, the drafts she submits are handled according to the agency's instructions. Anthropic, as "Processor", only processes that data as instructed in order to provide the Claude service.